The `/runbook` skill in Anthropic's Operations plugin defines its output as a Markdown document, a runbook for a recurring task, with eight sections in a fixed order. The template's headings are:

```markdown
### Purpose
### Prerequisites
### Procedure
### Verification
### Troubleshooting
### Rollback
### Escalation
### History
```

These headings come after a short header that carries the task name and a few details about the runbook.